Activity recording can start in organizations where you never planned to use Enterprise Frontier Safeguards (EFS). Suppose your profile in the Verification Portal (portal.anthropic.com) is linked to several eligible organizations, and you accept the terms of the EFS beta for one on Claude Platform on AWS. Recording then begins in that one and in the other eligible linked ones, and it can extend to organizations you link later. The feature that switches on and does this recording is the Compliance API.